**Money Forward's most active AI channel**

The most active AI-related channel at Money Forward began as a space for a small tool trial. Its role changed as the tool reached the whole organization in July, a rollout followed in August by a training workshop that Money Forward hosted with Anthropic. As Anthropic's case study records, that original trial space went on to serve as the company's official channel for Claude Code.